The config file of a helpdesk-summarization product holds three constants, typed in months ago: requests per minute, input tokens per minute and output tokens per minute. The product's gateway, a service that sits between its workers and the Claude API, paces traffic with them. An engineer notices that the constants no longer match what the Claude Console shows.

Hardcoded values drift when Anthropic adjusts an organization's limits. The fix is to have the gateway read the current limits from the Rate Limits API, part of the Admin API, once at startup and then again on a schedule. With Admin API credentials, the Python SDK call is short:

```python
client = anthropic.Anthropic()

def load_limits():
    return list(client.organization.rate_limits.list())
```

The gateway runs `load_limits()` at boot and from a recurring timer, and it replaces its pacing numbers with the values returned.